To archive a registered OIDC identity provider from a shell, send a POST with no body (`Content-Length: 0`) to the Claude API, with the issuer's ID in the path and an `org:admin` OAuth access token, never an Admin API key, as the bearer value:

```bash
curl https://api.anthropic.com/v1/organizations/federation_issuers/$FEDERATION_ISSUER_ID/archive \
    -X POST \
    -H 'Content-Length: 0' \
    -H 'anthropic-version: 2026-10-21' \
    -H "Authorization: Bearer $ANTHROPIC_API_KEY"
```

A suitable token comes from `ant auth login --scope org:admin` or a workload identity federation rule. The command invokes the Archive Federation Issuer endpoint.